**Q: When someone asks my converter tool for a pair it doesn't know, like furlongs to parsecs, I return the text "not supported" as an ordinary result. That's all Claude needs, right? I'm on the TypeScript Agent SDK.**

The text alone leaves the result looking like a normal one. In the TypeScript Claude Agent SDK, a custom tool handler that gets input it can't handle should return a text block explaining the problem and also set `isError: true` on the result. The flag is there so Claude can tell the user what went wrong rather than treat the failure as a normal result. Inside the handler, where `fn` is the conversion function looked up for the requested pair:

```typescript
if (!fn) {
  return {
    content: [
      {
        type: "text",
        text: `Unsupported conversion: ${args.from_unit} to ${args.to_unit}`
      }
    ],
    isError: true
  };
}
```

Python handlers spell the key `"is_error": True`.